"Tunnel stack" is the canonical name for what you run inside your network to attach to an MCP tunnel on Claude Platform (research preview). It consists of two containers: the proxy, which routes requests to your MCP servers, and cloudflared, which makes the outbound connection. Each stack serves a single tunnel, and you can replicate it across hosts for availability. When credentials are supplied through programmatic access, the setup component runs alongside the stack to provision them.